**Q: All our model traffic goes through an internal proxy that the whole company can use. Can we route our Cyber Verification Program traffic through it too?**

Not while it is open to the whole company. Under Red Team Access and Specialized Access in Anthropic's Cyber Verification Program, a gateway or proxy that you operate in front of the model has three obligations. It must admit only Approved Users (the people who perform or directly supervise the approved work) or their workload identities. It must use a short-lived credential of its own. And its logs and transcripts must be restricted to Approved Users and your security, IT-administration, or trust-and-safety teams. A proxy that admits every employee, or whose transcripts other departments can read, does not meet the requirement.